Your Anthropic account team must be involved before real traffic in two outcomes of the setup check for Enterprise Frontier Safeguards (beta) on Claude Platform on AWS. The first is a shared bucket: the one under **Sealed Safety Data storage** already gets data from another workspace, so new objects can't confirm your change. The second shows up on the Claude Console Workspaces page, where **Cases, transcripts** under **Data retention** is either absent or names a bucket different from your **Safety Case and Transcript storage** selection.